**Anthropic Java SDK 2.63.0: API features**

Version 2.63.0 of the Anthropic Java SDK (2026-09-15) added, in beta, the `compaction` parameter and signed compaction blocks. The parameter is modeled as a `CompactionConfig` union, a type that holds one of several variants. Also in beta, `input_transformations` gained `thinking_mismatch_allowed` entries. The release further listed auto mode tool permissions for Managed Agents, `url_sources` on the web fetch tool, a `workspace_id` parameter on user profiles methods, and enum types for workspace data-residency geo fields.